The policy team at an elevator-maintenance firm agrees to let Anthropic reach the dispatch assistant's bucket, and asks to see the exact edit. Their AWS organization has a resource control policy (RCP) denying AWS STS actions to outside principals, which blocks customer-owned storage for Enterprise Frontier Safeguards (EFS, in beta). This example shows the fix:

```json
{
  "Sid": "EnforceOrgIdentities",
  "Effect": "Deny",
  "Principal": "*",
  "Action": ["sts:*", "s3:*", "kms:*"],
  "Resource": "*",
  "Condition": {
    "StringNotEqualsIfExists": {
      "aws:PrincipalOrgID": "o-exampleorgid",
      "aws:PrincipalAccount": "804820989669"
    },
    "BoolIfExists": { "aws:PrincipalIsAWSService": "false" }
  }
}
```

Only the `aws:PrincipalAccount` line is new. Where a statement already lists accounts under that key, `804820989669` joins the existing list, with no second line. The team should know the scope: every principal in Anthropic's AWS account becomes exempt, for every action and resource that the statement covers.